**Q: What does an MCP server entry look like in a Claude Code plugin? Mine is a Node script that needs an API key.**

That matches the example in the plugin-structure skill from Anthropic's plugin-dev plugin:

```json
{
  "mcpServers": {
    "server-name": {
      "command": "node",
      "args": ["${CLAUDE_PLUGIN_ROOT}/servers/server.js"],
      "env": {
        "API_KEY": "${API_KEY}"
      }
    }
  }
}
```

Each named server goes under the `mcpServers` key, and the example gives it three fields. `command` is `"node"`, `args` holds the path to the server script, and `env` sets `API_KEY` to `"${API_KEY}"`. The script path starts with `${CLAUDE_PLUGIN_ROOT}`, the environment variable that plugins use for references to their own files. The JSON can go in `.mcp.json` at the plugin root, or the servers can be defined inline in `plugin.json`.